Browsing a run folder, a mathematics teacher sees pairs of files with similar names, and every finished answer closes with the same odd banner. She wants to know what instruction produced this pattern.

It comes from the fixed worker prompt in the math-proof plugin's `/math-proof:siege` skill. In that prompt DIR is the run directory and {Q} is the stem of a query file, such as round2_q3, extra_q1, r3_q2 or r3_verify. The worker, a sub-agent given one question, is told to read its task file DIR/{Q}.md first and to write its answer to DIR/{Q}.answer.md as it goes. When it has finished, whatever the outcome, the file's last line must be exactly:

```
=== END OF ANSWER {Q} ===
```

For round2_q3 that line reads `=== END OF ANSWER round2_q3 ===`. The prompt itself ends with the problem statement, verbatim, for reference.